The Brave (AppleScript) extension for Claude goes beyond tabs and navigation with two further tools. One is `execute_javascript`, which runs JavaScript in Brave Browser. The other is `get_page_content`, which reads the content of a page. They are the last two entries in the list of ten tools on the extension's Claude marketplace listing.